`.create_stream()` is how the Anthropic Rust SDK opens a stream for a Claude Messages API request. Its companion, `.accumulate()`, is the Rust message-accumulation helper, which collects all of the stream's events. The outcome is a complete `Message` object, identical to the one returned by the non-streaming Rust call `client.messages().create()`.